A knitting pattern explainer built on Claude has been tested once per question, with a plain pass or fail. Its creator plans repeated runs and written grader comments for next month, and assumes that a report has to wait until then.

It can be built today. In a Claude API hillclimb eval, the renderer that produces `report.html` reads `state.json` (hillclimb state schema v2), shows what is present and hides what is absent. A state holding only the required `metrics`, `variants` and `examples` arrays renders fine, with no placeholder values needed for the rest.

The same format grows with the project. Once the creator adds reps (repeated runs of an example), splits such as train, validation and test, judge explanations, attachments or confidence intervals (CIs), the renderer displays those too. She can leave optional fields out now and add each one when the data exists.